A sales vice president wants a technology license signed by Friday. The review memo from legal has one red mark and two orange ones, and he asks which of them actually stop the deal.

The memo came from the `ip-clause-review` skill in Anthropic's claude-for-legal `ip-legal` plugin, which defines both levels. 🔴 Critical means "Don't sign without fixing." Its examples are an assignment gap in a document that should have one, an unlimited license where a narrow one was intended, and an exclusive grant where non-exclusive was intended. 🟠 High means "Strongly push; escalate if they won't move." It covers ambiguous scope, a missing moral rights waiver in a moral rights jurisdiction, missing further assurances (the promise to sign later documents that perfect an assignment), and a narrow indemnity.

On that scale, the red item must be fixed before signature, and the orange ones are pushed hard and escalated if refused.